Which argument points Terraform at an Amazon Bedrock project when you manage Claude Managed Agents on Amazon Bedrock? The Anthropic Terraform provider uses the provider block's `workspace_id` for this, even though the name says "workspace." Agents, memory stores, and memories on Bedrock are then declared with these resources, or read through their data sources:

* `anthropic_beta_bedrock_agent`
* `anthropic_beta_bedrock_memory_store`
* `anthropic_beta_bedrock_memory`